Ephemeral hosting means one prompt, one container: a Claude Agent SDK agent starts, handles its input, prints the output and exits. The Claude Cookbook recipe "Hosting your agent" presents it as Tier 1a, using a Python research agent in Docker. It suffices for job-shaped tasks, meaning work in which each invocation is independent of the others. A cron job, a queue worker or a CI step can launch it, as can any other place where a command-line tool would run. Holding a conversation is outside its reach.